**Q: I've shipped plenty of integrations, and my instinct on a Zoom bot is to settle how it's allowed into meetings and how it authenticates before sketching the architecture. Does the Zoom plugin for Claude agree with that order?**

It does. The `/build-zoom-bot` skill, in the partner-built Zoom plugin in `anthropics/knowledge-work-plugins`, lists "Designing the bot before defining join authority and auth model" as a common mistake. Join authority and the auth model are therefore to be defined first, and the bot's design follows. Meeting join strategy is one of the areas the skill covers. For the auth side, the same plugin has a separate slash workflow, `/setup-zoom-oauth`, for choosing the auth model, scopes, and redirect flow for a Zoom app.